Guessing the author of each Claude event from whichever fields happen to exist worked for a climbing-gym chain's staff portal until two kinds of event both turned out to have `email_address`.

The Compliance API Activity Feed already labels the author. Each activity's `actor` is a discriminated union, meaning one field, `type`, determines which other fields are present. Its values are `user_actor`, `api_actor`, `admin_api_key_actor`, `unauthenticated_user_actor`, `anthropic_actor`, `system_actor` and `scim_directory_sync_actor`. Read that field first, as this Python function does:

```python
def author(activity):
    actor = activity["actor"]
    kind = actor["type"]
    if kind == "user_actor":
        return actor.get("email_address")
    if kind == "api_actor":
        return actor.get("api_key_id")
    return kind  # every other type, known or new, passes through
```

The last line keeps the portal running when new activity types ship. A forward-compatible handler passes through unrecognized `actor.type` and activity `type` values and ignores fields it does not expect.